For a team that wants Claude to answer internal questions in Slack and keep its docs current, one published example pairs a weekly stale doc check and decision log updates with a repeat questions recap, keeping one question per thread. Questions arrive in #product-questions, #company-wiki or #ask-anything, and Claude draws on connectors for Notion, Google Drive, Confluence, GitHub, Linear, Jira, Granola and Metabase. The Claude Tag guide for startups, dated November 13, 2026, offers this as its sample "Company brain" configuration.